**Q: How can I tell that my project's impact framing is solid, according to the bio-research plugin from Anthropic?**

The plugin's Optimization Function Selection skill gives six "good shape indicators." First, the project has a clear statement of its optimization function, the metrics by which it should be evaluated. Second, it earns a MEDIUM-HIGH score on at least one axis of that two-axis framework. Third, the framework matches the type of project. The fourth indicator is alignment with key stakeholders, and the fifth is communication that signals the framework clearly. The last is that the project has been benchmarked against comparable work.